The `/cold-start-interview` skill of Anthropic's corporate-legal plugin, in the anthropics/claude-for-legal repository, includes a conditional offer at the end of Part 1, the company profile. If the user did not upload a delegation of authority, the skill tells Claude to offer to write up the escalation and authority lines it captured as a standalone delegation-of-authority note. The user can then share and maintain that note.